The `/portfolio-status` skill in Anthropic's litigation-legal plugin (claude-for-legal repository) is meant for requests such as "where do we stand", "how many open matters", or a status across all active matters. Its stated purpose is one read that answers three questions: "what do I own right now, what needs attention, and what's slipping?" The output is scannable, designed for a counsel who has three minutes before their next call.